Cost estimates for untested Claude model and effort settings can be wrong; measured errors have run about 2× optimistic and 2.8× pessimistic. A setting skipped because it looked more expensive than the incumbent, the best passing setting so far, therefore stays eligible, and it returns to the search when recalibrated projections support testing it. The model × effort walk describes this treatment of pruned cells as calibrated deferral, as opposed to deletion.